**I started a message thread in the Claude Messages API and forgot the wait tool for async tools. I'll just add it to `tools` on the next request, right?**

That won't work. A thread begins with a create request, and every later request is a continue request, which can't send `tools`. The wait tool, the entry in `tools` that Claude calls to wait on async calls, has to be declared on the create request.

To fix a thread that lacks it, replay the conversation in a new create request that does declare the wait tool. Doing so changes `tools`, so on some models you leave `thinking` blocks out of the replayed conversation. Adding the wait tool also invalidates the prompt cache, which is another reason to declare it on the first request.